Gardeners ask an app why their tomato leaves curl, and the app's agent consults horticulture guides whose pages are built with JavaScript. The developer has been feeding it a tagged list of every menu, button, and link, although only the prose matters.

In the browser use tool (`browser_toolset_20260801`) on the Claude API, that tagged list is what `read_page` returns: the accessibility tree, with references such as `[ref_2]`. For articles, documentation, and other text-heavy pages, `get_page_text` is the suited member. It returns the page's visible text as plain text and gives priority to the main article content. Its only input is an optional `tab_id`, defaulting to the active tab.

The member is enabled by default for supported models such as `claude-sonnet-5-5`. The developer's browser code should build the result from rendered text, not raw DOM source, so hidden text doesn't reach Claude.